To confirm which Slack attachment a detach request removed, read the ID that the Claude Tag API sends back. The deleted attachment, called a Bundle target, appears by its `btgt_` ID under `bundle_target_id` and again under `id`, and the object has `"type": "bundle_target_deleted"`. This API is a beta restricted to Claude Enterprise organizations. The Python example below detaches a Bundle (a named set of access) and prints that ID:

```python
client = anthropic.Anthropic()

deleted_target = client.beta.organization.claude_tag.bundles.targets.delete(
    "btgt_011CZkZpBv9yQd6wKhAr8MnU1CZkZwPd5fSj8tMxUr3ZcH",
    bundle_id="capp_011CZkZjLP1cWxj5EtMmdgbq",
)

print(deleted_target.bundle_target_id)
```